An attorney who tried AI drafting tools some time ago remembers spending longer fixing the text than writing it, and doubts anything has changed. Cecilia Ziniti, Co-founder and CEO of GC AI, described that same experience in Anthropic's case study on her company's Claude-powered legal platform. "Before using stronger models, legal AI systems required more manual prompting and editing to reach a useful result," she said. The technology could assist with drafting and research, but outputs often needed significant cleanup before use, which limited their value for busy legal teams. She added: "Combine that with the need to verify sources, and early AI models alone didn't save time or yield more excellent results for most lawyers." GC AI set out to close that gap.